**Comparison: an AI agent and a human user in Dremio**

The Dremio Cloud listing in the Claude marketplace makes its case largely by comparing AI agents with the people who already use Dremio. The agents in question connect through Dremio's Model Context Protocol (MCP) server, and Dremio's central claim is that they interact with data exactly as users do in Dremio.

| Aspect | What Dremio's listing says about agents |
|---|---|
| Access controls | Agents respect fine-grained access controls. |
| Rows and columns | Agents respect row- and column-level security. |
| Business definitions | Agents respect shared business definitions. |
| Visibility | Agents see only what they are authorized to see. |
| Semantic consistency | Agents get the same consistency that teams rely on for analytics and BI. |
| Performance | Agents get the same performance that teams rely on for analytics and BI. |

The first four rows follow from the claim that an agent handles data as a Dremio user would. For the last two, the benchmark is the analytics and BI (business intelligence) work that teams depend on. Every row records Dremio's own description.

Alongside these claims, the listing has a "Tools" heading with seven entries. `RunSqlQuery` and `SemanticSearch` are among them, as are `GetSchemaOfTable` and `GetTableOrViewLineage`. The set is completed by `GetRelevantMetrics`, `GetFailedJobDetails` and `BuildUsageReport`.